Since an architecture practice swapped the credential that its server uses to reach its model provider, every review of the spec-drafting agents' sessions has ended in failure. Retrying by hand changed nothing.

Risk detection checks on a self-hosted Managed Agents server depend on one particular model: the server's inference credential must be able to call `claude-haiku-5-5`. The inference provider's requirements must be met as well.

When a check fails again after a retry, search the server log for `call failed`. The `status` value in those lines is the inference provider's answer, so it shows how the provider responded to the call. With that in hand, the practice's developer should confirm that the new credential can call `claude-haiku-5-5`, go through the provider's requirements, and then click **Run check** to try once more.